Your C# code doesn't pick the filenames of a Claude Managed Agents session (beta): the agent or the uploader does. For that reason a local copy is named after the file's ID, and `file.Filename` stays out of the path. For a listed `file` that passes the check `file.Downloadable == true`, the copy looks like this:

```csharp
var outDir = Directory.CreateDirectory(Path.Combine("session_files", session.ID));
using var download = await client.Files.Download(file.ID);
await using var target = File.Create(Path.Combine(outDir.FullName, file.ID));
await (await download.ReadAsStream()).CopyToAsync(target);
```

Listing goes through `client.Beta.Files.List`, while the fetch itself is `client.Files.Download`.